**Remote Microsoft 365 connector and HIPAA**

The remote Microsoft 365 connector for Claude Desktop on third-party inference is a server hosted by Anthropic, and it has not been evaluated for HIPAA compliance. Organizations that follow HIPAA should use the local connector, built into the desktop app, instead. A further limit concerns the inference provider: Anthropic's BAA doesn't cover Claude Desktop on Claude Platform on AWS or Claude Models on Google Cloud (Anthropic managed), even with HIPAA readiness enabled. PHI must be kept out of sessions that use these providers.